Lena maintains a community SDK for the Model Context Protocol (MCP). One test in the conformance suite fails, yet her code does exactly what the specification's wording says. She is tempted to bend the implementation until the test turns green.

SEP-2484 (created 2026-03-27, status Final) states which side wins. Conformance tests are derived from the MCP specification text and are subordinate to it. Where a test and the spec disagree, the spec is authoritative and the test is a bug. If Lena's reading is right, her SDK should keep following the specification, and the test is what needs fixing. The way to raise it is an issue in the conformance repository that cites the specific spec text which the merged test contradicts.